`budget` is an optional object on a Claude Managed Agents (beta) scheduled deployment, the resource that starts agent sessions on a cron schedule. You can pass it when creating the deployment or when updating it, and its shape is identical to that of a session budget. The deployment copies the cap onto each session it starts. As a result, the limit applies to every run separately and is not a cumulative ceiling. Amounts are in cents, so a cap of `"2000"` allows up to about $20 USD on every run.